**Troubleshooting Claude Desktop connected to Claude for Government**

**The app asks you to sign in again.**
Your session ended after a period of inactivity, and your agency sets how long that period is. Select the **Sign in again** button, complete the sign-in in the browser that opens, and the app reconnects. Your chats remain on your computer.

**Your access has paused.**
A usage limit may have filled. When that happens, access pauses until the limit resets. The **Usage** page in the Claude for Government web portal shows how much of your allowance you have used and when the reset comes. Questions about the allowance itself go to your organization's owner.

**The sidebar has no Plugins item.**
Look for **Customize**. Earlier versions of the app use that name for the place where plugins, connectors, and skills are managed.

**A connector, plugin, or skill you expected is not listed.**
Ask your organization's owner.

**The help desk wants a diagnostic report.**
Open the **Help** menu in Claude Desktop and look under **Troubleshooting** to make one. Export it to a file. Read through the file before you attach it to your ticket, so that you know what you are sharing.

**You are unsure whom to contact.**
Your organization's owner handles access and allowance. Your IT help desk handles problems with the app.